Long stretches of sleep that consume no tokens, broken by short periods of work known as runs, make up the timeline of the kind of agent that Anthropic calls always-on. This alternation between running and sleeping continues with no set end. The label "always on" therefore refers to how the agent seems to its user and not to continuous activity, a point made in William Hu's November 13, 2026 guide "Building always-on agents."